Amara, on call for a retail operations team that uses AWS, has to move an agent's run to 9:00 on weekdays, Los Angeles time, and wants one command she can paste.

The Managed Agents Update Deployment endpoint (beta) on Claude Platform on AWS does this. A deployment is a configured agent instance, and its `schedule` field holds a cron schedule:

```bash
curl https://aws-external-anthropic.$AWS_REGION.api.aws/v1/deployments/$DEPLOYMENT_ID \
    -H 'Content-Type: application/json' \
    -H 'anthropic-version: 2026-10-21' \
    -H 'anthropic-beta: managed-agents-2026-04-01' \
    --aws-sigv4 "aws:amz:$AWS_REGION:aws-external-anthropic" \
    --user "$AWS_ACCESS_KEY_ID:$AWS_SECRET_ACCESS_KEY" \
    -H "x-amz-security-token: $AWS_SESSION_TOKEN" \
    -H "anthropic-workspace-id: $ANTHROPIC_AWS_WORKSPACE_ID" \
    -d '{"schedule": {"expression": "0 9 * * 1-5", "timezone": "America/Los_Angeles", "type": "cron"}}'
```

She sets six variables first: the region, the deployment ID, the access key ID, the secret access key, the session token and the workspace ID. The request is signed with AWS SigV4, and the new schedule fully replaces the old one. Fields left out of the body keep their values.